**Creating the object an MCP widget uses for messaging**

Before an MCP app widget, an interactive UI shown inline in chat, can exchange messages with its host, it needs an object built from three things in order: name and version information, a capabilities object, and an options object. In the example from the messaging reference of Anthropic's `build-mcp-app` skill (`mcp-server-dev` plugin), capabilities are empty, the single option is `autoResize: true`, and "MyWidget" stands in for a real name. The object is an instance of the `App` class from `@modelcontextprotocol/ext-apps`.

```js
const app = new App({ name: "MyWidget", version: "1.0.0" }, {}, { autoResize: true });
```